A developer at an online shop notices that her delivery-tracking helper never seems to run unless the order-lookup helper ran first. She suspects that the two are one job split in half and looks for a worked case.

The support-desk example in Anthropic's single-agent-loop-kit repository contains the same pattern. Its single loop plan, from the "as-tool" example run audited 2026-10-09, gave the orders subagent `merge:shipping` and the shipping subagent `merge:orders`, so the two are joined.

The reasons ran in both directions. Shipping never runs without orders: it followed orders in 96 of 96 traces with shipping, which were 48% of all traces. Shipping cannot start without the orders result and reads about 760 input tokens per call. In that chain, the only job orders has is to hand over a tracking id. The plan rated both verdicts high confidence.